Oren has a 30-minute meetup slot and plans to show an agent building an app live. During rehearsal the terminal sits seemingly frozen for minutes, and he suspects a bug.

He is running the Autonomous Coding Agent Demo from Anthropic's claude-quickstarts repository, whose README warns: "This demo takes a long time to run!" The first session generates `feature_list.json` with 200 test cases. That takes several minutes and may appear to hang, which is normal because the agent is writing out all the features. Watching for `[Tool: ...]` output confirms that it is working.

After that, each coding iteration can take 5-15 minutes depending on complexity. Building all 200 features typically requires many hours of total runtime across multiple sessions. A complete build will therefore not fit in Oren's slot, so he has to plan the talk around a partial run.